**I serve `marketplace.json` from a URL, and installs fail with `its marketplace entry path does not stay inside the marketplace directory`. The plugin folder is right next to the file. What's wrong?**

When users add your marketplace as a bare `marketplace.json` URL, Claude Code downloads that one file and nothing else. An entry in your `plugins` array whose `source` is a relative path, such as `./plugins/formatter`, points at files that were never fetched, so it fails at install with that error.

There are two fixes. You can give every entry a source that can be fetched on its own, such as a `github` repository or an `archive` URL. Or you can host the marketplace in a git repository, so that Claude Code clones the whole tree.